The source-management skill in Anthropic's Enterprise Search plugin gives Claude four rules for a rate-limited source. It should not retry immediately. It should continue with the other sources so that the whole search is not blocked. It should tell the user which source is limited and that a retry is possible in a few minutes. For a digest that hits the limit mid-scan, it should note which time range was covered beforehand.